**Worked example: investigating a fall in conversions with Adspirer Marketing Analytics**

Suppose a marketer runs ads on Google and Meta, has connected both to Adspirer's Marketing Analytics plugin for Claude, and suspects that conversions have fallen. The plugin's read-only tools can be applied in sequence.

She begins by measuring the change:

```
/performance-review
```

The command returns a cross-channel scorecard for her connected platforms. It shows spend, conversions, CPA (cost per acquisition) and ROAS (return on ad spend), together with a blended total and the change against the previous period, so she can see whether the fall is there and on which channel.

Next she checks whether conversions are being recorded properly:

```
/tracking-audit
```

This audit grades conversion tracking on her ad platforms and in GA4 (Google Analytics 4), Tag Manager and the Meta Pixel, and it lists the gaps that need fixing.

With tracking reviewed, she asks Claude why her ads are not converting. Questions of this kind are what the `adspirer-analytics-attribution` skill is for. It diagnoses attribution and the funnel across channels, covering where credit for conversions lands, where the funnel drops and why ads may fail to convert.

Her last step looks at budget:

```
/wasted-spend
```

The review picks out spend that is not converting, such as particular search terms, keywords, placements and audiences, and proposes a fix for each. All three commands are read-only, so any change to the campaigns is hers to make.